Priya maintains a Prometheus server for her platform team, and she has just been handed a fleet of machines that run Claude Code cloud sessions in-house. Her first attempt at monitoring was a cron job that tails log files and counts lines.

Claude Code self-hosted environments, in public beta on Team and Enterprise plans, already expose what she needs. Each runner, the process that executes cloud sessions on her hosts, serves Prometheus metrics at `GET /metrics` on the same port as its `/healthz` endpoint. Series names begin with `claude_code_self_hosted_runner_`, for example `claude_code_self_hosted_runner_active_sessions`.

Her team also runs the optional autoscaling orchestrator, which starts runners as sessions queue. It publishes a separate set of series at `GET /metrics`, on the port that serves its own `/healthz`. Priya points Prometheus at each runner's health port and adds the orchestrator's health port as another target.